Validate External Key, in the Claude API's beta organization API, can answer with HTTP 200 even when the validation failed. Its example 200 response reports a failure:

```json
{
  "error": "error",
  "status": "failure",
  "type": "external_key_validation"
}
```

A client should therefore read the `status` field to learn whether the encrypt/decrypt roundtrip against the KMS key succeeded, since the HTTP status code does not settle that question.